# Loud Changes and Quiet Changes in Claude Opus 5.6

An upgrade from Claude Opus 5.5 to Claude Opus 5.6, a model built for long-running agentic coding and knowledge work, leaves one group of settings alone. Both models accept the same thinking, effort, and tool choice settings. The remaining differences fall into two classes, and each class calls for a different kind of checking.

**Changes that can break code.** There are eight:

1. 30-day data retention is required, except for eligible organizations.
2. Editing earlier turns returns an error by default.
3. Structured outputs have a new stop reason for rare schema mismatches.
4. Most nonstandard schema keywords return an error.
5. Computer use on Amazon Bedrock requires the toolset.
6. Some MCP server names return an error.
7. Fast mode requests can return an error.
8. Extended batch output isn't available.

**Changes that can arrive with no API error.** Two examples show the pattern. Claude Opus 5.6 calls server tools and client tools within one response more often than Claude Opus 5.5 does, so an application that uses both kinds should check its tool loop.

Thinking blocks, which hold the model's reasoning and are sent back on later turns, also travel less freely. Blocks from Claude Opus 5.5 carry over to several other models and aren't tied to an account. Blocks from Claude Opus 5.6 are dropped by the API when a request goes to another model, or when it comes from outside the account that produced them or a linked one. Keep sending the full history so Claude Opus 5.6 can read its blocks after a switch back. Continue each conversation in the account where it began, which on the Claude API means the organization.

On a cloud platform, check that platform's model ID and setup first.